Priya, a platform engineer at a logistics startup, already keeps her company's Anthropic organization in Terraform files. During a review, a teammate asks whether one organization-wide switch can also live in code: the one that decides if Anthropic's Compliance API is on.

It can. The Anthropic Terraform provider, kept in the GitHub repository anthropics/terraform-provider-anthropic, manages an Anthropic organization and Claude Managed Agents resources as code. Its `anthropic_compliance_settings` resource controls whether the Compliance API is turned on for the organization. Priya adds this block to turn it on:

```terraform
resource "anthropic_compliance_settings" "example_compliance_settings" {
  state = { enabled = {} }
}
```

The provider is in public beta, so breaking changes may require updates to her configuration. `terraform init` installs it from the Terraform Registry for any configuration that uses `source = "anthropics/anthropic"`, its only official source address.